The `anthropic-beta` header is what enables the beta-only body fields that Claude Code sends, such as `context_management` and tool search's `defer_loading`. Header and fields travel together. If a gateway passes the body along but drops the header, the API encounters fields it doesn't recognize and returns `Extra inputs are not permitted`. The same error arises when a gateway forwards an Anthropic-format body to an upstream with a different schema. For a gateway that drops the header, configure it to forward `anthropic-beta`.